A designer at an architecture studio tells the studio's admin, Tobias, that Claude's shell commands in Cowork can't download what they need. She used an individual plan before and asks him to change "Which sites to allow". Tobias searches the admin screens and finds no such label.

The studio is on a Team plan, and on Team and Enterprise plans the admin sets network access for Cowork shell commands for the whole organization in **Organization settings > Capabilities**, under different names:

| Individual plan name | Organization name |
| - | - |
| **Use the internet while making files** | **Allow network egress** |
| **Which sites to allow** | **Domain allowlist** |
| **Add a website** | **Additional allowed domains** |

Tobias turns on **Allow network egress**, chooses a **Domain allowlist** value, and enters any extra domains under **Additional allowed domains**. His choices apply to everyone in the organization, not only to the designer.